The engineer who set up a radio station's show-notes pipeline is moving to another team and will be taken off that project's area on Claude Platform. The producer fears that the pipeline's Claude API credentials will die with the move.

The outcome depends on who owns the key. A personal key belongs to a user, and it stops working in a workspace (a section of an organization's API usage) shortly after that user is removed from it. A service account key follows its service account, and it stops working shortly after the service account is removed from the workspace. It keeps working when the user who created it is removed. A pipeline on the engineer's personal key will break, so it should switch to a service account key, with that service account left in the workspace.